Claude's Files API serves two purposes. First, a file is uploaded one time, and later requests refer to it by its `file_id`. Second, files that were created by skills or by the code execution tool can be downloaded. Skills, or Agent Skills, are reusable packages of instructions, metadata and optional scripts that Claude uses when they are relevant to a task.